**How do I state which Claude Code versions my plugin targets? My attempt under `engines` got a complaint from the validator.**

The `claude-code` value under `engines` in the plugin manifest has to be a semver range of Claude Code versions:

```json
{ "engines": { "claude-code": ">=2.1.0" } }
```

If Claude Code can't read your value as a semver range, `claude plugin validate` prints:

```text
Must be a version range such as ">=2.1.0"; got "<value>". It will be ignored at load time.
```

Note the last sentence of that message: an unreadable value is ignored when the plugin loads, so it expresses no version requirement. Replace it with a proper range such as `">=2.1.0"` and validate again.